Copying settings from an older pipeline, a developer at a verified security vendor brings along the beta header `output-300k-2026-03-24`. The old pipeline wrote enormous fuzzing test suites with Claude Opus 4.8, and she expects the same length from Claude Mythos 5.2.

That expectation is not supported. The header applies on the Message Batches API, where it lifts output to as much as 300k tokens for these models: Claude Opus 5.5, Claude Opus 5, Claude Sonnet 5.5, Claude Sonnet 5, Claude Haiku 5.5, Claude Opus 4.8, Claude Opus 4.7, Claude Opus 4.6 and Claude Sonnet 4.6. Claude Mythos 5.2 is absent from that list.

The published max output for Claude Mythos 5.2 is 128K tokens, which is the synchronous Messages API limit. She can generate each suite in parts, or keep the longest jobs on a listed model through batches.